Handling the `next_page` cursor by hand is unnecessary when an Anthropic SDK or the `ant` CLI lists Workload Identity Federation (WIF) service accounts, federation issuers or federation rules, because later pages are requested as they are needed. Each SDK language has its own construct for this: `for` (Python), `for await` (TypeScript), `Paginate()` (C#), `ListAutoPaging()` (Go), `autoPager()` (Java), `pagingEachItem()` (PHP), `auto_paging_each` (Ruby) and `auto_pager()` (Rust).

```python
client = anthropic.Anthropic()

for service_account in client.organization.service_accounts.list(limit=20):
    print(f"{service_account.id}: {service_account.name}")
```